**The `vimInsertModeRemaps` setting in Claude Code**

`vimInsertModeRemaps` maps a two-key sequence typed in INSERT mode to Escape, so the sequence returns you to NORMAL mode in Claude Code's vim editor mode. This `~/.claude/settings.json` example turns on vim mode and maps `jj`:

```json
{
  "editorMode": "vim",
  "vimInsertModeRemaps": { "jj": "<Esc>" }
}
```

Each key in the object is exactly two printable characters typed in sequence. The only supported target is `"<Esc>"`.